`thinking.display`, the Claude Messages API field that sets which text thinking blocks hold, returns a 400 error when it is sent with `type` `"disabled"` or `"between_tools"`. The field also can't make a block appear: when Claude skips thinking there is no thinking block, whatever the value. This combination is rejected:

```json
{"thinking": {"type": "disabled", "display": "summarized"}}
```